Account-level and user-level OAuth lead to different guides in the Zoom plugin for Claude (anthropics/knowledge-work-plugins). Server-side jobs that use account-level credentials are covered by "Backend Automation (S2S OAuth)", and pairing account OAuth with event-driven backend processing is covered by "Server-to-Server OAuth with Webhooks". User-level OAuth in a multi-tenant SaaS app is the subject of "SaaS App OAuth Integration". When OAuth scopes and tokens do not match, the guide to open is "Token and Scope Troubleshooting". All four appear in the use-case index of the plugin's `zoom-general` skill.